Raising or lowering the spend cap of a Claude Managed Agents session is allowed as long as the new figure is greater than what the session has already used at list prices. A session capped at $25.00 can be moved to $40.00 with the body below, where `"4000"` counts cents. Send it to `POST /v1/sessions/$SESSION_ID` with the `managed-agents-2026-04-01` beta header, and it updates the session's existing `budget`.

```json
{ "budget": { "type": "limit", "max_list_cost": { "amount": "4000", "currency": "USD" } } }
```